**Which Claude project tag calls actually modify anything? I want to put those behind a dry-run flag.**

Two of the Admin API's project tag endpoints write data, and both sit under `https://api.anthropic.com/v1/organizations/apps`:

```
POST /project_tag_keys/{project_tag_key_id}/values
POST /projects/{claude_project_id}/tags
```

The first is Add Project Tag Value, which puts a new value on a tag key's list. The second is Update Project Tags, which sets or removes tags on one project. The other four project tag endpoints are `GET` requests, so your dry-run mode can leave them running. Project tags in the Admin API are a beta feature, under the beta header `ce-project-tags-2026-10-09`.